**Where a Claude tool's argument list is declared**

For Claude to pass the right arguments to a tool, the Claude API request has to spell out their names, their types and which ones are mandatory. JSON Schema is the format: an object type, a `properties` map of arguments, and a `required` list.

```python
"input_schema": {
    "type": "object",
    "properties": {
        "title": {"type": "string"},
        "end": {"type": "string", "format": "date-time"},
    },
    "required": ["title", "end"],
}
```

That schema sits under the `input_schema` key, which joins `name` and `description` to form the complete tool definition.